**Q: Do I have to write out the task breakdown myself for a Claude Code agent team? And what if the lead only makes a couple of huge tasks?**

You don't have to write it. The lead, meaning the session that coordinates the team, breaks the work into tasks and assigns them to teammates automatically. If it isn't creating enough tasks, ask it to split the work into smaller pieces.

A useful target is 5-6 tasks per teammate. That amount keeps every teammate productive, and it lets the lead reassign work when one of them gets stuck. Teammates are the separate Claude Code instances working under the lead. Agent teams are an experimental feature that is off by default and turns on with `CLAUDE_CODE_EXPERIMENTAL_AGENT_TEAMS=1`.